Halfway through a run, the agent behind a nightly data-cleanup job stops making progress. The C# service that launched it only prints text from the event stream and never sends anything back. The agent's toolset was configured this way:

```csharp
DefaultConfig = new() { PermissionPolicy = new BetaManagedAgentsAutoPolicy() },
```

That line selects the `auto` permission policy of Claude Managed Agents (beta). Under `auto`, a tool call can pause for your approval, and the loop that reads the session's events has to answer it. With the Anthropic C# SDK, the answer is a tool confirmation event, where `id` is the paused call's ID and `allowed` is your decision:

```csharp
await client.Beta.Sessions.Events.Send(session.ID, new()
{
    Events = [new BetaManagedAgentsUserToolConfirmationEventParams
        { ToolUseID = id, Result = allowed ? "allow" : "deny" }],
});
```

The decision comes from a person or your own rule. When nobody is watching the run, deny; never allow every paused call.